# Credentials and user profiles in flagged-message reads

Investigating a Safety Case means reading the flagged messages that Anthropic listed in it. On Claude Platform, the Safety Cases API (beta) decides whether a read succeeds by looking at the credential, the message, and one request header.

The ordinary credential is an access token with the `flagged_messages:read` scope. Its reach stops at what the organization's Safety Cases list: a message that appears in none of them can't be read with the token. The same listing rule covers every read on Claude Platform on AWS and on Claude Models on Google Cloud (Anthropic managed).

Being listed isn't always enough. If the message was sent with a user profile, an access token can't read it, and the request returns a 404 error. In that situation Anthropic writes the message's Transcript file to the workspace's Case bucket, so the investigator turns to that file. The fallback exists only for a workspace that has a Case bucket.

A second kind of credential can go further. Some Enterprise Admin API keys can read messages sent with a user profile, though only in some organizations. A key with that ability has to be paired with the right use of the `anthropic-user-profile-id` header, and the right use depends on the message being read:

- For a message sent with a user profile, the header carries that user profile's ID. Leaving the ID out, or supplying the ID of a different user profile, returns a 404 error.
- For any other message, the header is omitted. Supplying an ID returns a 404 error.

A client using such a key therefore sets the header per request. A fixed default value would break every read of a message that has no user profile or a different one.